**Q: My system prompt is around 700 tokens. Too short to cache on Opus? And while I'm asking, what are Claude Opus 5's other limits?**

That length clears the bar on Claude Opus 5, whose prompt-cache minimum is 512 tokens. It falls short on Claude Opus 4.8, where the minimum is 1024.

The other Opus 5 limits are these:

- **Context window:** 1M tokens, which is both the default and the maximum.
- **Max output:** 128K tokens.
- **Fast mode:** offered on the Claude API only.
- **Rate limits:** Opus 5 draws on its own bucket, separate from the combined pool that the Opus 4.x models share.